**Q: Which fields show the repos a Claude Code agent proxy profile gained or lost in an update? And is the list complete?**

Read the `github_access_changes` entries of the `ccr_agent_proxy_profile_updated` activity in the Compliance API feed (`GET /v1/compliance/activities`). `repos_added` names the repositories, in owner/name form, that the profile can now read and write to. `repos_removed` names those it can no longer write to. `repo_count` is the total number of repositories it can read and write to after the change. The lists are not always complete: each one holds at most 100 entries, and `repos_truncated` is true when `repos_added` or `repos_removed` was capped and omits some changed repositories. Both lists are also empty when the change involves the legacy "all" access mode.